When a person wants their tasks synced and Claude's memory brought in line with what they are doing now, one command covers both jobs. It draws on current activity to refresh the stored context. That command is `/update`, and it belongs to Claude's Productivity plugin, so it is available once that plugin has been added.